The Quick Reference Card at the top of REFERENCE.md, in the applying-brand-guidelines skill of Anthropic's claude-cookbooks repository, gives two lists for the fictional Acme Corporation. "Must-Have Elements" are the company logo on the first page or slide, correct brand colors with no variations, approved fonts only, consistent formatting throughout, and a professional tone of voice. "Never Use" covers competitor logos or references, unapproved colors or gradients, decorative or script fonts, pixelated or stretched logos, and informal language or slang.